**Q: When Claude sends `insert_line: 5`, does the new text go before line 5 or after it? And why did I get a 0?**

The text goes after it. In the `insert` command of the Claude API's text editor tool (`str_replace_based_edit_tool`), `insert_line` identifies the line that the inserted text follows, so a value of 5 places it between the existing lines 5 and 6. A value of 0 is valid and means the beginning of the file. That is the position for something like a Python module docstring, as in this `input`:

```json
{
  "command": "insert",
  "path": "primes.py",
  "insert_line": 0,
  "insert_text": "\"\"\"Module for working with prime numbers.\"\"\"\n"
}
```

Your handler should put that `insert_text` ahead of the file's current first line.